**An issue tracker "designed for product teams"**

Product teams are the audience named for one issue tracker's interface in the Claude plugin marketplace, where a listing speaks of a "fast, streamlined interface designed for product teams." The tracker in question is Linear, which the listing also calls modern. The listing making these claims is the one for the Linear plugin, which connects Claude Code to Linear.